**Q: If I copy one of the Claude Approvals starter policies into our repo, won't it start failing our pull requests right away?**

Normally it won't. Both Claude Approvals starter policies, "Let Claude approve when Code Review passes" and "Keep two people on each change", begin in observe mode, which is set by this line in `.claude/approvals.yml`:

```yaml
mode: observe
```

In observe mode the **Claude Approvals** check on a GitHub pull request shows what the policy would decide, and it normally counts as passing. That lets you compare the policy's decisions with what your reviewers decide before you enforce it. Observing can still cost money, because Claude Approvals can start billing once the policy file is on the default branch.